# Troubleshooting: a plugin's connector does not connect in Claude Desktop

**Symptom.** A Claude for Government administrator uploaded a plugin package under **Plugins** on the admin portal's **Config** page, the setting that delivers packages to members in Claude Desktop (none are delivered by default). The plugin includes a connector, and that connector does not connect.

**Check Member-added connectors.** This setting sits on the **Connectors** card and controls which connectors members can use in Claude Code beyond web search and administrator-added ones. In Claude Desktop it also governs connectors that arrive inside plugins. Its three values lead to different results:

- **None**, the default, does not let the plugin's connector connect.
- **Only these** lets it connect when it appears in the **Allowed connectors** list. For Chat and Cowork, the entry has to be by server URL.
- **Any connector** lets it connect, subject to the block list below.

The setting applies to Claude Code and Claude Desktop 2.2553.0 or later, and earlier versions ignore it. It takes effect only after the agency has the **Claude Code** section on the **Config** page.

**Check Blocked connectors.** When **Any connector** is selected, look at the **Blocked connectors** list under it, which starts empty. The list blocks connectors in Claude Code, but an entry made by server URL also reaches plugins' servers in Claude Desktop 2.16120.0 or later. Look for the plugin server's URL among the entries.

**The reverse problem.** If a server that you meant to block is still reachable, see how the entry was made. An entry by **Server name** is compared with the name that a connector is given, not with the server it reaches.